What does a log line show right after Java code asks the Claude API to cancel a Message Batch (Messages API requests submitted together for asynchronous processing)? With the Claude Java SDK, the cancel call returns a `MessageBatch`, and printing that object's `processingStatus()` gives the word `canceling`, with the "-ing" ending and a single "l". A log that records the batch ID next to the status looks like this:

```java
MessageBatch canceled = client.messages().batches().cancel(batch.id());
System.out.println(canceled.id() + " " + canceled.processingStatus()); // <id> canceling
```